# Collection Paths and Item Paths in Anthropic's Organization API

Anthropic's beta Organization API arranges external key configs and federation issuers around two kinds of path. A collection path names the type of resource and stops there. An item path adds the ID of one resource. The HTTP method and the kind of path together determine the operation.

External key configs show the pattern. A `POST` to the collection path, `POST /v1/organizations/external_keys`, is Create External Key, and it creates a config that the caller's organization owns. A `GET` on that path, `GET /v1/organizations/external_keys`, is List External Keys, which lists the configs in the caller's organization. On the item path, `GET /v1/organizations/external_keys/{external_key_id}` is Get External Key and retrieves a single config by ID.

A `POST` means something different on the item path. `POST /v1/organizations/external_keys/{external_key_id}` is Update External Key, which changes an existing config. The update is partial, so fields left out of the request keep their current values.

Federation issuers follow the same layout for creating and reading. `POST /v1/organizations/federation_issuers` creates an issuer, `GET /v1/organizations/federation_issuers` lists issuers, and `GET /v1/organizations/federation_issuers/{federation_issuer_id}` gets one of them. These three issuer endpoints carry a credential condition: each requires an OAuth access token with the `org:admin` scope, and Admin API keys are not accepted.